**No valid arguments, no execution**

A weather tool cannot look anything up when its streamed arguments amount to an unfinished string such as `{"city": "Par`. Claude's fine-grained tool streaming can produce input like that, since fragments are not validated on the server. The application skips execution and lets Claude know what went wrong, unless the call is to a strict tool and its block never closed, in which case the call is simply omitted from the next request. For every other unparseable call, the report takes the form of a `tool_result` block with `is_error` set to `true`.